Restaurant managers brainstorm with a menu assistant that runs on Claude Sonnet 5.6 and can edit the live menu files. One muses, "the lunch section feels crowded." The developer wants that to start a discussion, with dishes removed only when someone actually asks.

For products where Claude should edit only on explicit request, this prompt block steers it toward caution:

```text
<do_not_act_before_instructions>
Do not jump into implementation or change files unless clearly instructed to make
changes. When the user's intent is ambiguous, default to providing information, doing
research, and providing recommendations rather than taking action. Only proceed with
edits, modifications, or implementations when the user explicitly requests them.
</do_not_act_before_instructions>
```

Under these instructions, an ambiguous remark should draw information, research and recommendations, such as which lunch items overlap. A clear order like "remove the club sandwich" is the explicit request that lets Claude go ahead with the edit.